**The agent saved `/mnt/session/outputs/model.xlsx`. Do I request that path from the API?**

I expected to pass the sandbox path to some download call in Claude Managed Agents. Python SDK.

**Answer:** Retrieval goes by file ID through the Files API. The agent writes deliverables to `/mnt/session/outputs/` inside the sandbox, and you get them in two steps: list files with the session ID as `scope_id`, then download by ID.

```python
files = client.beta.files.list(scope_id=session.id, betas=["managed-agents-2026-04-01"])
for file in files:
    print(file.id, file.filename)
```

Here `client` is your `Anthropic()` instance and `session` is your Managed Agents (beta) session. Filtering by `scope_id` requires the `managed-agents-2026-04-01` beta header on the list request, which is why the call uses the `beta` namespace and passes `betas` explicitly.